**Q: How does paging work when listing files on `/v1/files`? My responses don't match a coworker's, and we're hitting the same endpoint.**

Compare your headers. When the Files API left beta on the Claude API on August 19, 2026, the response format began to depend on whether the request carried `files-api-2025-04-14`.

Without that beta header, listing files used `page` and `next_page` for pagination. It also accepted an `ids[]` filter, which narrows the list to specific file IDs. With the header still attached, the request succeeded but came back in the previous response format.

So one of you is probably sending the old header. Whoever has it should drop it and update the listing code to use `page` and `next_page`.